After switching from Python to a Go project, Ingrid expects to spend an afternoon wiring language support, tool connections and helper workflows into Claude Code one piece at a time. She wonders whether such things come packaged together.

They do, as Claude Code plugins. A plugin bundles LSPs (language servers, available for every major language), MCPs (connections to existing tools), skills, agents and custom hooks (logic that runs deterministically at points in the agent lifecycle). To get started, Ingrid runs:

```
/plugin
```

She installs what she needs from the official Anthropic plugin marketplace. If she is tempted by a community plugin, a caution applies: community plugins are not reviewed or sanctioned by Anthropic, and in a managed environment she should check with her administrator before installing third-party plugins.